**Disable thinking or lower effort for a lean Claude Haiku 5.5 pipeline?**

*Our tagging job never used thinking on Haiku 4.5. I deleted the `thinking` field to keep it that way on 5.5. Good enough?*

Deleting the field doesn't do what you want: on Claude Haiku 5.5, adaptive thinking stays on when a request omits `thinking`. Switching it off requires an explicit value:

```json
"thinking": {"type": "disabled"}
```

For a workload that ran on Claude Haiku 4.5 without thinking, or with a small budget to save tokens, the recommended move is to choose a lower effort level through `output_config.effort`. At a lower level Claude Haiku 5.5 thinks less, and it can skip thinking altogether when a request is simple.